Two colleagues are planning upgrades from previous Claude versions: one is taking a project to Claude Mythos 5.2, and the other is taking a different project to Claude Fable 5.2. When they compare reading lists, they find the same Claude Platform document on both. Migration to either model is covered by the "Claude Fable 5.2 and Claude Mythos 5.2 migration guide".